# Walkthrough: tracing one Python process from laptop to build server

This walkthrough follows a script that uses the `anthropic` package v2 (Claude API version `2026-10-21`) and builds its client with `Anthropic()`, passing no credential.

The client takes the first of these that is set and ignores the rest. The TypeScript `@anthropic-ai/sdk` v1 client uses the same order.

1. `ANTHROPIC_API_KEY`
2. `ANTHROPIC_AUTH_TOKEN`
3. The profile that `ANTHROPIC_PROFILE` names
4. The workload identity federation variables
5. The active profile on disk, meaning the one the `active_config` file names, otherwise `default`

**On the laptop,** both of the first two variables are exported. The key wins, and the client logs a warning once.

**On the build server,** neither is set, but the federation variables and an `active_config` file both exist. Python v1 put the active profile ahead of federation whenever that file existed or `ANTHROPIC_CONFIG_DIR` was set, and TypeScript v0 also ranked the profile first. Python v2 chooses federation. Setting `ANTHROPIC_PROFILE` keeps the profile in use.

**Pinning the choice in code** ends the search. A credential passed to the constructor is the only one used, with no look at the environment or disk. Python v1 worked this way too, and TypeScript v1 follows the same rule.

**One step needs a different identity,** so the script derives a second client:

```python
other = client.with_options(auth_token=token)
```

A credential given to `with_options()` or `copy()` replaces the client's own, whatever kind either is. If the first client came from a config or profile, the base URL and headers from that source are dropped and the new credential's are used. A base URL that the script passed itself stays.